# Troubleshooting: Claude Code says "Fast mode is currently unavailable" behind an LLM gateway

**Symptom.** Your organization has fast mode enabled, Claude Code reaches the Anthropic API through an LLM gateway, and `/fast` answers "Fast mode is currently unavailable". Fast mode is Claude Code's higher-speed, higher-cost configuration for supported models.

**Background.** Before it offers fast mode on the Anthropic API, Claude Code normally asks `api.anthropic.com` whether your organization may use it. This availability check does not follow `ANTHROPIC_BASE_URL`. The message above appears when Claude Code never sends the check and also has no cached success from an earlier one.

**Causes.** Look for either setup:

1. `ANTHROPIC_BASE_URL` names your gateway, and `ANTHROPIC_API_KEY` holds a key that the gateway issued and that doesn't have the format of an Anthropic API key.
2. `CLAUDE_CODE_DISABLE_NONESSENTIAL_TRAFFIC` is set, which makes Claude Code skip the check.

**Fix.** One variable covers both setups. Set it in your shell before you start Claude Code:

```bash
export CLAUDE_CODE_SKIP_FAST_MODE_NETWORK_ERRORS=1
```

**What the fix cannot do.** This variable, like the related `CLAUDE_CODE_SKIP_FAST_MODE_ORG_CHECK`, alters only the check that runs on the client. It grants no access. Should the API reject a fast mode request because your organization really has fast mode disabled, Claude Code sends the request again at standard speed and switches fast mode off. From then on, `/fast` tells you that your organization has disabled fast mode. To enable it, an admin of a Console organization uses **Capabilities > Claude Code**, and an Owner on Team or Enterprise uses **Organization settings > Claude Code**.